When you need to know where on disk a Claude Code background session is making its edits, look at the session's working directory: once Claude has moved the session into its isolated git worktree, that directory is the worktree path. You check it from inside the conversation, which you enter by attaching to the session. For a session with the short ID `7c5dcf5d`, the shell command is:

```bash
claude attach 7c5dcf5d
```